The MCP Registry, the official registry of Model Context Protocol (MCP) servers at `registry.modelcontextprotocol.io`, does not remove servers that have security vulnerabilities. Its maintainers generally believe in keeping the registry open and pushing moderation to subregistries, the downstream registries that may set their own moderation policies. Malware is a separate case: the registry, which is in preview, removes servers containing malware regardless of intentions.